One API key, scoped to the whole organization, serves a toy manufacturer's manual-writing tool. Its developer has twenty commands to run in a row, all meant for the same workspace, and doesn't want to repeat the workspace on each line.

In the `ant` CLI, the Claude API's command-line tool, the global `--workspace-id` flag sends a `wrkspc_...` ID as the `anthropic-workspace-id` header, for API keys scoped to the organization. Setting `ANTHROPIC_WORKSPACE_ID` does the same thing, so exporting it once covers the batch:

```bash
# Per command
ant models list --workspace-id wrkspc_...

# For the whole shell session
export ANTHROPIC_WORKSPACE_ID=wrkspc_...
ant models list
```

The flag name has a second meaning to watch for. Admin API commands define their own `--workspace-id`, and on those commands it names the workspace that they manage.